**How to run a new test of the riv2025-long-horizon-coding-agent-demo agent**

These steps follow the `CLAUDE.md` (state as of 2026-02-26) of Anthropic's AWS re:Invent 2025 demo, in which an agent on AWS Bedrock AgentCore builds an app from a GitHub issue. The repository is archived, unmaintained and provided as-is for reference.

1. Reset all state. This deletes the `agent-runtime` branch, which holds the generated app, clears SSM (AWS Systems Manager) and empties S3.

```bash
make reset
```

2. If you changed code or prompts, find the URI of ECR (the image registry), log Docker in, rebuild and push.

```bash
make show-config
aws ecr get-login-password --region us-east-1 | docker login --username AWS --password-stdin <ECR_URI>
docker build --platform linux/arm64 -t <ECR_URI>:latest .
docker push <ECR_URI>:latest
```

3. If the image changed, update the runtime so that it picks up the new image and environment variables. Then check until the output shows `"status": "READY"`, which takes about 15-20 seconds.

```bash
make update-runtime-env
make get-runtime
```

4. Create an issue and add a rocket reaction, substituting the new issue's number for `ISSUE_NUM`.

```bash
gh issue create --repo KBB99/riv2025-long-horizon-coding-agent-demo \
  --title "[MVP] Canopy Build" \
  --body "Build the Canopy app as specified in BUILD_PLAN.md."
gh api repos/KBB99/riv2025-long-horizon-coding-agent-demo/issues/ISSUE_NUM/reactions -f content=rocket
```

5. To skip the wait for the 5-minute poller, trigger the workflow directly.

```bash
gh workflow run "Agent Builder" --repo KBB99/riv2025-long-horizon-coding-agent-demo -f issue_number=ISSUE_NUM
```

6. When a running session has to end, copy its session ID from the GitHub issue comment and pass it to the stop target.

```bash
make stop-session SESSION_ID=<session-id-from-issue-comment>
```